**A wrong clock as the hidden cause of a `401`**

If the machine running your workload keeps inaccurate time, Anthropic can refuse a JWT whose other claims are all correct. Workload Identity Federation on Claude Platform tolerates only 30 seconds of skew when it checks timing. After decoding the token, compare three claims with the current time: two must already have passed, namely `nbf` and `iat`, and one must still lie ahead, namely `exp`.